Cyera's legal team has a Claude Cowork plugin with 20 playbooks that pre-reviews inbound NDAs (non-disclosure agreements). According to Anthropic's case study of the cybersecurity company, the team launched the plugin on day one. Inbound vendor NDAs are assessed against Cyera's positions, including whether terms overstep or run too weak, and response bullets are drafted for a lawyer to review and send.